# How to turn off an MCP server in Claude Code and keep its configuration

Sometimes you want Claude Code to leave an MCP (Model Context Protocol) server alone in one project without deleting its setup. The `/mcp` panel handles this.

1. At the Claude Code prompt, open the panel:

   ```
   /mcp
   ```

2. Find the server. Connected servers show how many tools they provide, and the panel flags any server that advertises the tools capability while exposing none.
3. Toggle the server off. Claude Code stops connecting to it and keeps its configuration. The server stays in the `/mcp` list, marked as disabled.

**Where the choice is saved.** Claude Code writes the toggle to `~/.claude.json` per project, using one of two lists.

`disabledMcpServers` holds opt-outs, and Claude Code does not connect to anything named in it. It covers servers you configured, plugin servers, servers your organization provides through managed settings, the claude.ai connectors that Claude Code fetches itself, and built-in servers that are on by default. A claude.ai connector that you switch off with the per-project toggle is recorded under its display name, such as `claude.ai Slack`.

`enabledMcpServers` holds opt-ins. It applies to built-in servers that start out off, such as `computer-use`.

**If you edit the file by hand,** match each server to its own list. The two lists cover separate sets of servers, and Claude Code checks just one of them for any given server, so one list can never override the other. A regular server placed in `enabledMcpServers` is ignored, and so is a default-off built-in server placed in `disabledMcpServers`.